**Troubleshooting: An MCP Decision Has No Visible Record**

**Symptom.** The Maintainers of a Model Context Protocol (MCP) SDK settled a design question in a chat channel of their own, and other maintainers cannot find the outcome or the reasoning.

**What is allowed.** Both the decision and the channel are legitimate. MCP Maintainers steward specific areas such as SDKs, documentation or Working Groups, have write access to the matching repositories, and decide matters in their area independently. Any maintainer group may also pick communication channels beyond the main one.

**Cause.** The record is missing from the required place. MCP technical governance is facilitated through one Discord server shared by all maintainers, https://discord.gg/modelcontextprotocol, and all decisions and their supporting discussions must be recorded and made transparently available there. The rule serves the purpose of MCP's formal governance model, which is transparent decision-making and community participation.

**Fix.** Record the decision on the shared Discord server along with the discussion that led to it. Posting the outcome alone does not meet the requirement.

**If the matter needs a higher level.** Maintainers escalate to Core Maintainers, who steer the specification and overall direction. Their group meets every two weeks to discuss and vote on proposals and to cover any other topics needed. A smaller proposal can be discussed and voted on in the shared Discord server instead. In-person meetings are less frequent: the Lead Maintainer, Core Maintainer and Maintainer group should attempt to gather every three to six months.